A manuscript tool lets novelists upload an entire series and ask about continuity errors. The upload screen needs a limit in words, because writers do not think in tokens. The developer's old note says that a million tokens holds about 750k words, and she is about to reuse that figure for Claude Haiku 5.5.

That figure belongs to models from before the current tokenizer. The current tokenizer, introduced with Claude Opus 4.7 and used by Claude Haiku 5.5, fits roughly 555k words in 1M tokens. Measured in characters, 1M tokens is about 2.5M Unicode characters.

Claude Haiku 5.5 has a 1M token context window, so 555k words is the rough figure to size the upload limit against. A 700k-word series looks acceptable under her old note but would exceed the window on Claude Haiku 5.5.